**Q: Many of my watched companies are tiny startups with no logo on file. What happens to their lines in the takeaways part of the S&P Global funding-digest slide?**

They get a gray circle with the company's initial in white, and not a colored circle. The funding-digest skill in the S&P Global plugin (anthropics/financial-services repository) fills the Key Takeaways section with 3–5 left-aligned, one-line takeaways. Each is prefixed with a small company logo, about 0.35" tall, or with the gray circle when no logo is available. Takeaways include valuation context where it is available, for example "at a $5B post-money valuation". A down-round or negative takeaway may carry a small red dot prefix; otherwise the text has no color.